No message arrives from Anthropic when one of your users removes their Claude account. That person can't sign in with Claude afterward, and you choose what to do with the account they hold in your product. A similar lockout affects some members of Claude Enterprise organizations, including ones who originally registered through Claude. Both cases are why an app offering Sign in with Claude, a beta service, gives each account another way to log in.